**GL Reconciler: an overview of the plugin**

GL Reconciler is a plugin for Claude, listed in the Claude marketplace at claude.com/marketplace/plugins/gl-reconciler. Its subject is general ledger (GL) reconciliation, the accounting work of checking that the general ledger agrees with a subledger, the more detailed record that sits behind it. A mismatch between the two is called a break. The listing summarizes the plugin in one line: "Finds breaks, traces root cause, routes for sign-off."

Five components are listed. Four of them are skills: audit-xls, break-trace, gl-recon and xlsx-author. The fifth, gl-reconciler, is listed separately from the skills and carries the plugin's own name.

Two of these components perform the reconciliation itself, and their names are easy to confuse.

The gl-reconciler component works across asset classes for a trade date. According to the listing, it reconciles the general ledger to the subledger, finds the breaks, traces their root cause, and then routes the exception report for sign-off. Its description therefore covers the same three steps as the plugin's one-line summary.

The gl-recon skill is described in terms of matching and classification. It reconciles the general ledger to the subledger for either a trade date or a period, and it matches at the position level or the transaction level. Breaks that it surfaces are each classified by likely cause.

Both components are intended for the same occasions, namely daily and month-end reconciliation runs.